A Zoom bot has to keep trying while the user it represents has not yet arrived or a retriable error has occurred, and it has to stop eventually. The partner-built Zoom plugin's Linux Meeting SDK example handles this with a loop bounded by `join_retry_attempts`, pausing the same `join_retry_interval_ms` before each retry. A non-retriable error ends it with false, and so does running out of attempts. The loop is the body of `joinMeetingWithRetry`.

```cpp
for (int attempt = 1; attempt <= config.join_retry_attempts; attempt++) {
    // attempt Join(); before a retry:
    this_thread::sleep_for(
        chrono::milliseconds(config.join_retry_interval_ms)
    );
}
```